# Specification: a daily catch-up job for customer-owned storage

**Purpose.** The organization webhook events `external_storage.failed` and `external_storage.recovered` (beta, Claude API) can be missed, so they shouldn't be the only signal. This job catches up on missed events at a regular interval.

**Request.** For each bucket that Anthropic's daily check covers, the job calls `GET /v1/organizations/external_storage/{external_storage_id}` with an Admin API key or an `org:admin` token. That call needs the `anthropic-beta: efs-2026-10-01` header, as does listing workspaces to find the ones that a failure affects.

**Rules.**

| Observation | Interpretation |
| --- | --- |
| `status.healthy` is `false`, and no failure event came | The bucket may have failed before the events were added to the endpoint. Buckets at several organizations, ours included, may also have started failing on the same day, when events and emails might be missed and the flag is usually `false`. |
| No events of any type | Our default workspace's encryption key may have failed. If it encrypts the endpoint's name, description or signing secret, every event might be missed until it works again. `status.healthy` stays up to date. |
| `status.last_checked_at` hasn't moved | The check is reaching no result, so `status.healthy` is unchanged and both events might be missed until a check reaches one. Review the IAM roles that give Anthropic access, since a removed or changed role can cause this. |

**Event order.** `external_storage.recovered` usually follows the next passing daily check within minutes. The job must tolerate a recovery with no earlier failure, and two failures in a row.

**Not covered.** Writes that fail and resume between two checks might produce no event, and they leave the flag unchanged. A separate monitor watches for objects arriving in the bucket while we send requests.